**Can't I just loosen the current rule's match so our new batch job gets in too? It's on Idira SWA, but its Claude API access should differ from the web app's.**

Leave the existing rule as it is. In Workload Identity Federation, a federation rule matches a workload's SPIFFE ID from Idira Secure Workload Access (SWA) and targets the Anthropic service account the workload acts as. A workload that needs different access gets a new rule and a new service account, keeping one rule for each service account.

For the batch job, create a service account, then create a rule with the job's full SPIFFE ID in `subject_prefix` and the new account's ID in `service_account_id`. Set the new IDs in the job's `ANTHROPIC_FEDERATION_RULE_ID` and `ANTHROPIC_SERVICE_ACCOUNT_ID`.